# Worked Example: Handling One Legal Request with Claude and Sandstone

This example follows an in-house lawyer whose department uses Sandstone, a system for legal work, and who has added the Sandstone connector to Claude. The connector's tagline on the Claude marketplace is "Find and manage legal requests."

**The request arrives.** A colleague sends a contract question over Slack. It could equally have come through Teams, email or anywhere else the business works. According to Sandstone's marketplace listing, the legal team begins such a request with full context rather than from scratch.

**The lawyer gathers background.** In a conversation with Claude, she asks for the history behind the request. She then asks Claude to search past matters and agreements for related work. The connector supports both steps without her leaving the conversation. Sandstone's stated aim is that each piece of past work becomes precedent instead of an archive.

**The lawyer records next steps.** She asks Claude to create a task and add a comment. Claude can do this only because she allowed it when she connected. That permission covers creating and updating requests, tasks and comments, and without it Claude could not make these changes for her.

**The lawyer reaches a limit.** Finally, she asks Claude to give a new teammate access to the Sandstone workspace. The connector does not permit this, since Claude cannot change who has workspace access. The same would be true if she asked Claude to touch billing or to delete records in bulk.